What worries a QA engineer most is generated code that executes without error and quietly returns the wrong result. JetBrains CTO Vladislav Tankov named that same risk when he spoke with Anthropic in August 2026: code that runs but produces wrong answers is, in his words, "the most expensive kind of failure to catch." That is why he gave weight to one finding from JetBrains's evaluations. When Claude Fable 5's code ran, it passed JetBrains's tests far more often than the code from either Opus model in the comparison. Tankov described this as making Claude Fable 5's answers more trustworthy.